# Troubleshooting: unexpected actions with `computer_toolset_20260801`

This entry covers Claude's computer use toolset, in which a model such as Claude Opus 5.5 requests desktop actions through member tools like `screenshot` and `left_click`, and your application runs them.

## The coordinates are wrong and nothing explains why

Claude might make a mistake or hallucinate when it outputs specific coordinates. Summarized thinking, a summary of the model's reasoning returned with the response, can show what it was aiming for and expose the problem. If your logs hold no thinking text, that is the default: models that support the toolset omit it. Set `display: "summarized"` on the thinking configuration to receive it.

## Claude picks an odd tool or takes a surprising step

Errors and hallucinations can also occur in tool selection, and Claude might solve a problem with an action you didn't anticipate. Check whether the task uses a niche application or spans multiple applications at the same time, since reliability might be lower in both cases. Careful prompting is the remedy for complex requests.

## Scrolling does nothing

The scroll action takes a direction (up, down, left, or right) and an amount. Some applications don't respond to it. In those, a keyboard alternative such as Page Down can help move the view.

## A spreadsheet cell isn't selected as intended

For selecting individual cells, use the fine-grained mouse controls `left_mouse_down` and `left_mouse_up`, along with modifier-key combinations. Complex spreadsheet operations might take more than one attempt even with those controls, so a retry is not by itself a sign of a broken integration.